A tutoring company is exactly half owned by an outside investor. Before its staff submit work to Anthropic's k12-teacher-skills project, the company's founder wants to know whether that investor is lumped together with the company under the terms.

The k12-teacher-skills Individual Contributor License Agreement (CLA), version 2.2, treats a contributing legal entity and the entities linked to it by control as a single Contributor. It defines "control" as any one of three things:

1. The power, direct or indirect, to cause the direction or management of the entity, whether by contract or otherwise.
2. Ownership of fifty percent (50%) or more of the outstanding shares.
3. Beneficial ownership of the entity.

The three tests are joined by "or," so meeting one is enough. An investing entity that holds exactly 50% of the outstanding shares meets the second test and is part of the same Contributor.